**Three linked organizations, two kinds of response**

Picture a daily Security posture check over three linked organizations. Two return 200 from the Compliance API's Security posture endpoint, and the third returns 404 each time because the endpoint does not serve it. The third counts as not read. For the other two, you keep a list entry holding the `evaluated_at` of the earliest 200 each one gave. That stored time is per organization, and it is what the check calls the first run.